**A reviewer asked why the write-up of my eval hill-climb doesn't list results case by case. Did I leave something out?**

No. After hill-climbing a Claude-powered app (repeatedly running an eval, changing the app and rerunning), per-case detail belongs in `report.html`. The short text report is meant to point there and not to duplicate that material inline.

What the reviewer finds depends on which builder generated the file. The full viewer offers transcripts, while the lite version offers trace files. Check that your write-up, whether it is a PR description or a markdown file, refers the reader to `report.html`, and that you regenerated the file one last time after the loop ended. Then send the reviewer there for any individual case.